**Questions and answers: Beautiful.ai MCP's knowledge base, `get_` tools and `list_` tools**

Beautiful.ai MCP is a presentation connector in the Claude marketplace. These questions cover its shared knowledge base and two groups of its tools, the retrieval tools whose names begin with `get_` and the listing tools whose names begin with `list_`.

**Who writes the connector's shared knowledge base?**
According to the Claude marketplace listing, it is written only by Beautiful.ai staff admins. The listing also says that the knowledge base is curated.

**Does any tool name refer to shared knowledge?**
One does, and it is `list_shared_knowledge_notes`.

**Which other tools begin with `list_`?**
There are four more, for a total of five: `list_icons`, `list_shared_themes`, `list_slide_templates` and `list_themes`. Two of them concern themes by name, and only one of those two includes the word "shared".

**What are the retrieval tools?**
Seven tools begin with `get_`. Three have "presentation" in the name: `get_presentation`, `get_presentation_links` and `get_presentation_theme`. Three have "slide" in the name: `get_slide`, `get_slide_examples` and `get_team_slide_template`. The seventh, `get_context`, contains neither word.

**Is there a subject that appears in both groups?**
Themes and slide templates both do. For themes, the retrieval side has `get_presentation_theme`, while the listing side has `list_themes` and `list_shared_themes`. For slide templates, `get_team_slide_template` is the retrieval tool and `list_slide_templates` is the listing tool.